**Is there a trash or undo window in the Claude Compliance API? An artifact I've tracked for weeks now returns a 404 that names it, and I'd love to get it back.**

Deletes made through the Compliance API are permanent. When an ID you knew before starts returning a 404 whose message names the resource or its type, the content has usually been removed. A Compliance API delete call may have removed it, or a retention policy may have. For files and artifacts there is a third possibility: a user deleted the related chat in claude.ai. "Usually" matters here, because files and projects in the new projects experience can return 404 while they still exist, and a bare `Not found` isn't about the resource at all.